For a market-research tool, every question needs different helpers: one day a pricing reader, the next a patent skimmer. The developer wrote a script that creates dozens of saved agents in advance, and most are never used.

Inline agents in Claude Managed Agents (beta) remove that step. An inline agent is never saved. It is defined at the moment work is handed out, either by the agent that the session runs or by a dynamic workflow, a program the agent writes to run many agents in the background. The inline agent uses the model, tools, MCP servers, and skills of the session's agent. When a workflow defines inline agents, it writes a system prompt for each one.

They are on by default with this configuration, which is not available on Amazon Bedrock:

```json
{
  "multiagent": { "type": "multiagent_20261001" }
}
```